A change of certificate option on an MCP tunnel in Claude Enterprise is a swap of installs. You set up a second install that uses the new option and remove the install that was running, so the second takes its place. One precondition applies: if a certificate authority (CA) replacement is under way on the tunnel, complete it before you begin the swap.